**A health script that always shows green**

Marisol wrote a small script that checks her organization's telemetry destination and prints "OK" whenever the HTTP status is 200. It kept printing "OK" on an afternoon when the receiving server was switched off.

Her script calls the Claude API's Test a Telemetry Destination endpoint (beta), `POST /v1/organizations/telemetry_destinations/{destination_id}/test`. That endpoint answers with HTTP 200 whether or not the destination replied to the test span with a 2xx status, so the status code cannot tell her how delivery went.

The verdict is in the response body. Her script has to read `result.type`: `success` means that the destination answered with a 2xx status, and `failure` means that the span was not delivered, with the reason in `error`. A passing body looks like this:

```json
{
  "result": {
    "type": "success"
  },
  "type": "telemetry_destination_test"
}
```